**Q: I installed the Claude Agent SDK. What function do I actually call to get an agent going?**

Call `query`. It is the main entry point of the Claude Agent SDK in both Python and TypeScript, and it creates the agentic loop, the cycle in which Claude works through your task step by step. What you get back is an async iterator, not one finished answer, so you loop over it and receive messages while Claude is still working. In Python the loop is written with `async for`, and in TypeScript with `for await`. Here it is in Python:

```python
import asyncio
from claude_agent_sdk import query, ClaudeAgentOptions


async def main():
    async for message in query(
        prompt="Review utils.py for bugs that would cause crashes. Fix any issues you find.",
        options=ClaudeAgentOptions(
            allowed_tools=["Read", "Glob"],
            permission_mode="acceptEdits",
        ),
    ):
        print(message)


asyncio.run(main())
```